**Decision guide: demo app, default stack or your own stack**

The archived Anthropic repository riv2025-long-horizon-coding-agent-demo, made for AWS re:Invent 2025, offers two routes in its CLAUDE.md onboarding. Both come after a prerequisite check for AWS CLI v2, Docker, AWS CDK, GitHub CLI and Node.js 18+, done by running `aws`, `docker`, `cdk`, `gh` and `node` with `--version`. Any missing tool has to be named to the user first.

**Do you want the existing demo?** Choose Path A, which deploys the Canopy app. Otherwise choose Path B and create a new project.

**On Path B, will the default stack do?** Claude Code suggests React + Vite + Tailwind for the frontend and Lambda + DynamoDB + CDK for the backend, and it accepts any other choice. Departures can touch the deployment workflows. As CLAUDE.md described them on 2026-02-26, deploy-preview built the app and deployed it to CloudFront, and deploy-infrastructure built the shared/backend code, ran CDK tests and deployed the stack. Output from the agent's subprocess could be read in CloudWatch through Python logging/OTEL.

| Choice | Adjustment |
|---|---|
| Frontend other than Vite | Update the build step in `deploy-preview.yml` |
| Backend other than Lambda | Add a new deploy workflow, since `deploy-infrastructure.yml` assumes CDK + Lambda |
| Database other than DynamoDB | VPC config may be needed in the CDK stack |

**What changes at launch?** Path B repeats the Canopy deployment steps with the project's name supplied:

```bash
make update-runtime-env PROJECT_NAME={name}
```

A Docker rebuild is part of this launch. Prompts are baked into the image, so the image is rebuilt once the new project's prompt files exist.